An immunologist has a research idea he likes and wants it examined for weaknesses before he commits years to it. Page 2 of the Problem Ideation Document, titled Critical Analysis, is built for that examination. The document is the 2-page output that the Intuition Pumps skill in Anthropic's bio-research plugin tells Claude to write. Page 2 has six parts. Fixed vs. Floating Parameters separates what must stay constant from what can adapt. Key Assumptions & Risk Assessment rates the assumptions behind the project. Traps Avoided records which ideation pitfalls were navigated around. Alternative Approaches gives a Plan B and a Plan C. Literature Context places the work among related papers. Next Steps names the first 3 concrete experiments or analyses he would run.